At a coworking space, the front-desk computer stays logged in to a room-booking service as the receptionist. A member borrows it, adds the service's connector in Claude, and clicks **Continue with Claude**. The booking service ignores existing sessions in this flow, so the member signs in with their own Claude account.

Sign-up from a connector, part of the signing in with Claude beta, permits treating a logged-in person as logged out. When that person then signs in as someone else, the choice of account is the developer's. The server logs the person in to the chosen account and names it on the permission screen, where a person allows an OAuth client such as Claude.

One thing is ruled out: the `sub`, the identifier used to look up the person's account, must not be stored on the receptionist's account that the browser was already logged in to.